Scripts that pass `--type file` when adding a session resource need no edit for v2 of the Claude API's `ant` CLI (API version `2026-10-21`). The flag is still accepted, and it can also be left out. Since no value other than `file` is possible there, v2 supplies it automatically. This applies to the beta command `ant beta:sessions:resources add`, where `--type` is now optional.